**Q: Once SpotDraft is hooked up to Claude, can it search across all our contracts rather than just pulling up one at a time? I assumed it could.**

Yes, that assumption is correct. According to the SpotDraft listing in the Claude marketplace, Claude can search and filter across your entire contract repository once the plugin is connected. For an individual contract, Claude can pull up its details, its metadata and its version history. The plugin also covers two related kinds of lookup: Claude can look up counterparties, meaning the other parties to your contracts, and it can look up templates. All of this draws on the SpotDraft workspace that you connect to Claude.